**The hill-climb loop's role in latency work**

The eval hill-climb loop improves a Claude-powered app by applying one change per round and rerunning a fixed eval. When the goal is lower latency it keeps two jobs. It supplies saved state, the on-disk record that survives interruptions and shows what was tried. It also climbs prompt-text changes, but only after the latency search, which measures model, effort and thinking together, has fixed the model and effort.